Work that your application started for a call is yours to stop if it must not go on. In Claude Managed Agents (beta) with async tools, the server can close a call, as happens at an interrupt, and the stream then shows an error result that you didn't send. The same kind of result also marks denied calls and failed built-in or MCP calls.